**Q: I heard a Claude Code hook can look over the whole conversation before the session stops and check that the work is finished. True?**

Yes. The hook-development reference in Anthropic's plugin-dev toolkit calls these context-aware prompt hooks: the LLM reads the transcript file at `$TRANSCRIPT_PATH` and decides from it. The example is a `Stop` prompt hook with matcher `"*"` that checks tests, the build, unanswered questions and unfinished work, approving only when everything is complete:

```json
{
  "Stop": [
    {
      "matcher": "*",
      "hooks": [
        {
          "type": "prompt",
          "prompt": "Review the full transcript at $TRANSCRIPT_PATH. Check: 1) Were tests run after code changes? 2) Did the build succeed? 3) Were all user questions answered? 4) Is there any unfinished work? Return 'approve' only if everything is complete."
        }
      ]
    }
  ]
}
```